**Where does the file name come from when I download a chat attachment, and can my tooling pick it up automatically?**

The Claude Enterprise Compliance API puts it in a response header, in RFC 5987 extended form for every name, ASCII or not:

```
Content-Disposition: attachment; filename*=utf-8''<percent-encoded filename>
```

curl's `-J` (`--remote-header-name`) option does not read the `filename*` form, so with curl you choose the name yourself through `--output`. A script has two sources: the file's `filename` field in the chat messages or Get file metadata response, or the decoded `filename*` value.

Whichever one you use, treat the name as untrusted before it becomes an output path:

- Keep only the base name.
- Allow only characters that are safe on your filesystem.
- Refuse any name that begins with `-` or `.`.